A developer at a real estate startup summarizes commercial leases with Claude and wants the model to approach them as a legal specialist would. So far he has been pasting a line about expertise somewhere among the lease text.

The Claude API has a `system` parameter, separate from `messages`, and the Claude Cookbook guide "Summarization with Claude" uses it to give Claude a role for legal documents. The summarization instruction and the document stay in the user message. In the Anthropic Python SDK:

```python
response = client.messages.create(
    model="claude-sonnet-5-5",
    max_tokens=8192,
    system="You are a legal analyst known for highly accurate and detailed summaries of legal documents.",
    messages=[{"role": "user", "content": prompt}],
    stop_sequences=["</summary>"],
)
```

In this call, `prompt` contains the lease and asks for the summary inside `<summary></summary>` tags, while `stop_sequences` ends generation at the closing tag. The guide uses the same legal analyst sentence for both its basic and its example-based summarization functions.